**When the first backup model also fails in Claude Code**

A backup model can be unreachable too, for example a retired model still pinned in a settings file. Claude Code handles that entry the way it handled the primary model and passes the request to the next model listed, stopping at the first one that accepts. The ordered list behind this behavior is the fallback model chain. It comes from the `--fallback-model` flag or from the `fallbackModel` array in settings:

```json
{
  "fallbackModel": ["claude-sonnet-5", "claude-haiku-5-5"]
}
```

Here `claude-haiku-5-5` receives the request only after `claude-sonnet-5` fails.